Planning next quarter's rollout, the product lead for a veterinary clinic scheduling tool has two blanks in a spreadsheet: which clinics can receive Enterprise Frontier Safeguards (EFS), and how many user profiles engineering must set up on Claude Platform. Guessing from the clinic count is tempting.

Both answers follow from the offering's classification. An offering is promptable if end customers (here, the clinics) give Claude open-ended instructions and get open-ended output. It is non-promptable if the product reliably limits instructions, output, or both. That classification sets which end customers the offering can serve and how many user profiles it needs.

The lead therefore classifies each offering in the tool separately, then applies the requirements for promptable and non-promptable offerings, which contain the rules for EFS. For zero data retention (ZDR) in a non-promptable offering, the Anthropic account team explains how the eligibility check applies.